**Q: What if the person is halfway through logging in at the moment I send the sign-out? Is there a race?**

There is a window. With the Claude Enterprise Admin API's beta endpoint `POST /v1/organizations/users/{user_id}/sign_out`, a sign-in that's already under way can complete while the request runs or as late as 5 minutes afterward.

Handle it in two ways. First, check the audit log export or the Activity Feed, and send the request again if either shows the person signing in after your call. Second, remember that those records don't include sign-ins to apps such as Claude Code. If the person was signing in to such an app, wait 5 minutes and resend. Repeating the request is safe and ends whatever session, trusted device or OAuth token they gained since the first.